**Discovery caching for Claude connectors**

Discovery caching is Claude's storage of the OAuth documents it fetches for an MCP server: the protected resource metadata (RFC 9728) and the authorization-server metadata (RFC 8414) that it points to. The cache is global, keyed by URL, and has a staleness window of about five minutes by default. A developer who changes `scopes_supported`, or any other discovery field, should allow about five minutes before Claude uses the new values.